**The Admin API's validate call for customer-managed keys**

The Admin API's validate call tests a customer-managed encryption key (CMEK). It has two counterparts that run the very same check: the **Verify** action in the Claude Console and the **Add** action on claude.ai. In the Claude Console, a failed check appears as **Connection failed**. The reasons behind a failure depend on where the key lives, so troubleshooting follows a separate set of causes for AWS KMS, for Google Cloud KMS and for Azure Key Vault.